Eleven days from first commit to merge, roughly 750,000 lines of Rust, and 99.8% of the existing test suite passing are the figures Anthropic reported on May 28, 2026 for a rewrite from Zig to Rust that had not yet reached production. The project was Bun, the person carrying out the port was Jarred Sumner, and the tool was Claude Code's dynamic workflows.